**`modelPricing` and Bedrock application inference profiles**

The managed `modelPricing` setting in Claude Code (v2.1.242 or later) prices an Amazon Bedrock application inference profile with the `overrides` row of the model that the profile routes to. This happens once Claude Code has resolved the profile to that model. Resolution comes from one of two places: your `modelOverrides` map, which maps Anthropic model IDs to provider-specific IDs, or the `bedrock:GetInferenceProfile` lookup.